After an acquisition, an e-learning group has three engineering teams. One calls Claude on Claude Platform, one on Amazon Bedrock, and one on Claude Models on Google Cloud (Google managed). A developer hopes that a single request will get all of them zero retention on the most capable models.

Access to Enterprise Frontier Safeguards (EFS), which is in beta, depends on the platform:

- **Claude Platform:** the Programs page in the Claude Console, where an Organization Admin accepts the terms once Anthropic confirms eligibility.
- **Amazon Bedrock:** AWS.
- **Claude Models on Google Cloud (Google managed):** the Anthropic account team.

On the last two, EFS is not currently available with a Business Associate Agreement (BAA) with Anthropic. Should the group later want to offer EFS to its own customers, that follows a separate path from getting it for its own use.